A user of Anthropic's IP Counsel plugin who wants to adjust a single setting in their practice profile does not need to repeat the full cold-start setup interview or edit YAML by hand. Phrases such as "update my profile", "edit my config", "change my [thing]" or simply "customize" are the intended triggers. The user can name a profile section or describe the desired change in their own words. The skill that handles this, found in the ip-legal plugin of the claude-for-legal repository on GitHub, is named `customize` and is invoked as `/ip-legal:customize`.